An agent that needs a style guide or background on a project still gets that material from you after its Messages API loop is replaced by managed infrastructure. You can write it into the system prompt, provide it as file resources, or deliver it through skills. These are the three ways to inject context in Claude Managed Agents, the beta Claude Platform product with the header `managed-agents-2026-04-01`.